**Worked example: a win-back campaign with the Campaign Monitor plugin for Claude**

A marketer wants to reach subscribers who have gone quiet. With the Campaign Monitor marketing platform connected to Claude, the job takes three requests.

*Defining the audience.* She starts with "Build a segment of subscribers who haven't engaged in 90 days." A segment is a group of subscribers who match a condition. The plugin shows her lists, their custom fields and the segmentation options, then previews the segment with an estimated size. The segment is saved once she approves it.

*Drafting the email.* Her second request is "Draft a win-back email for inactive subscribers in our brand." The plugin builds the email with her brand colours and fonts and sets both the subject line and the preview text. Its drafting tools all begin with `draft_campaign_`. They include `draft_campaign_create`, `draft_campaign_get_branding`, `draft_campaign_get_email_summary` and `draft_campaign_finalise_email`. Text, image, button and social links blocks each have an add tool and a replace tool, such as `draft_campaign_add_button_block` and `draft_campaign_replace_button_block`, and there is also `draft_campaign_remove_block`. Styling has two tools, `draft_campaign_update_global_styles` and `draft_campaign_update_section_style`. The finished email is saved as a draft.

*Checking it.* Before anything goes out, she asks the plugin to audit the latest draft against email best practices. It flags issues like the length of the subject line, absent preview text, and problems with links and images, and it leaves the draft unchanged.

The last step happens in Campaign Monitor itself, where she reviews the saved draft and sends it.